A facilities coordinator knows that someone wrote up the office move plan, and that people argued about the dates somewhere. He has Anthropic's enterprise-search plugin installed and wonders what he should type to get Claude looking for it.

Everyday wording is enough. The plugin's `search` skill lists trigger phrases in its description: "find that doc about...", "what did we decide on..." and "where was the conversation about...". It also applies whenever a user is looking for a decision, document or discussion that could live in chat, email, cloud storage or a project tracker.

So the coordinator can write "find that doc about the office move" to locate the plan, or "where was the conversation about the move dates" to locate the argument. He does not need to know which tool holds either one, because the skill searches all connected sources in one query.